Lucía inherited a budgeting workbook from the previous treasurer of her sailing club. Half of one column shows `#REF!`, Excel warns about a formula that depends on itself, and she is afraid to test a higher membership fee in case the whole thing falls apart.

Claude in Excel, part of the Claude add-in for Microsoft 365, works on the workbook she has open and covers each of these problems. It debugs `#REF!` errors and circular references, and it runs scenario tests without breaking the model, which fits her question about fees. It can also analyze the data, write new formulas, and build a sheet from a template. Because Claude cites back to specific cells, Lucía can look at the cells behind an answer. She can start by asking Claude to debug the broken column and then request the fee scenario.